**Q: We've set up our new Compliance API key and I've looked through the Analytics page. Where do I pull the audit events and usage numbers from the period when we were on Claude for Government Web?**

You won't find them in either place, and administrators can't download them. Activity from Claude for Government Web, the retired web app, isn't included in the Claude for Government Compliance API, and it isn't included on the Analytics page. Missing web app events or usage figures there are therefore expected, and they don't indicate a problem with your new key. If you're looking for this history because of a legal hold or records request that covers the web app, your Anthropic representative is the person to contact.